**Q: Every request from my macOS writing assistant repeats the same long style guide. Is there a flag I flip in the Swift package so Claude caches it?**

No flag exists, and none is needed to get caching. Claude for Foundation Models (Anthropic's beta Swift package for Apple's Foundation Models framework, targeting the OS 27 betas) applies prompt caching for you automatically. What it withholds is the tuning. You cannot choose the cache TTL, meaning how long cached content lives, and you cannot pick where cache breakpoints, the markers that define what gets cached, are placed. Those controls have no representation in Apple's provider protocol, so the package doesn't expose them.